**To be safe I'm planning to send every fallback-related beta header on my Claude Messages API calls. Is the full set required before the retry credit works?**

One is sufficient, provided it's valid on your platform. The four beta headers that can enable fallback credit are alternatives to each other. They form two families with two dates each:

| Family | Headers |
| --- | --- |
| `fallback-credit-` | `fallback-credit-2026-07-01`, `fallback-credit-2026-06-01` |
| `server-side-fallback-` | `server-side-fallback-2026-07-01`, `server-side-fallback-2026-06-01` |

The `fallback-credit-` pair is listed on every supported platform. The `server-side-fallback-` pair isn't listed for Amazon Bedrock, Amazon Bedrock (bedrock-runtime) or Claude Models on Google Cloud (Google managed). Fallback credit, still in beta, bills cached content at the read price when a refused request is retried on another model with the refusal's token.